**Q: After release, is it still people staring at production looking for bugs?**

Humans watching production for bugs is the traditional version of the Maintain stage. In the AI-native software development lifecycle (SDLC) from Claude Academy's playbook, agents monitor live deployments. When a control band is breached, the breach is diagnosed and written back into the loop as a new `intent.md`. That is the same kind of file used in the Plan stage, where Claude captures pain points in a form that is human readable and machine actionable. A production problem therefore re-enters the lifecycle as planning input, which links the Maintain stage back to Plan.